`show-schedule` is a skill in Appointment Booking for GoHighLevel, a MakeBox plugin in the Claude marketplace. It shows the GoHighLevel calendar for today, tomorrow or this week. The view includes each visit with its customer, time and status. Its description says to use it when someone asks what is on their calendar, or asks about their schedule, appointments or bookings.